A startup's only operations lead, Rafael, has limited time for setup questions and wants to know in advance which decisions he will have to make himself.

Phase 2 (Interview) of the `oncall-setup` skill in Anthropic's oncall-kit repository fills the policy blanks that cannot be mined from incident history. The skill estimates about 15 minutes of questions. Claude asks only these eight blocks, one at a time, and offers mined suggestions where it has them:

1. Paging criteria
2. Severity norms (a page, a business-hours ping or a morning log line)
3. Escalation owners
4. Deploy windows
5. Escalation timeout and fallback alerting
6. Alert-rule proposal format and install mode
7. The read-only guarantee, which is a statement rather than a question
8. Lifecycle windows and standing reports

The answers are written into `ONCALL.md`, the team's policy file.